`parseResponse` is a helper in the Claude Agent SDK's TypeScript terminal example for `AskUserQuestion`, the tool through which Claude asks clarifying questions. It splits the typed reply on commas, keeps the numbers that match an option, and joins those options' labels with `", "`. If no valid number is found, the raw text becomes the answer. For `multiSelect` questions, the example asks the user to enter numbers separated by commas.

```typescript
function parseResponse(response: string, options: any[]): string {
  const indices = response.split(",").map((s) => parseInt(s.trim()) - 1);
  const labels = indices
    .filter((i) => !isNaN(i) && i >= 0 && i < options.length)
    .map((i) => options[i].label);
  return labels.length > 0 ? labels.join(", ") : response;
}
```